**Who runs the MCP servers behind a tunnel**

Running the servers is your work. Suppose a team has two MCP servers on its private network and wants a Claude Platform agent to use them: the team keeps operating both servers itself, and something else only has to carry traffic to them. That routing role belongs to an MCP tunnel, a research preview feature that forwards to one or more such servers without hosting any of them.